Before a ferry operator's timetable agent goes live, its developer has to send every model call through a relay that the company runs. On a self-hosted Claude Managed Agents server, that relay is a model gateway, and the requests it accepts decide which of four setups applies:

| The gateway accepts | Setup |
| --- | --- |
| Claude API requests, one long-lived credential | Default `anthropic` provider with `ANTHROPIC_BASE_URL` |
| Claude API requests, with short-lived tokens, a credential in another header, or its own model IDs | `anthropic-messages` |
| Amazon Bedrock's InvokeModel format | `bedrock-invoke` |
| The `rawPredict` format of Claude Models on Google Cloud (Google managed) | `vertex-raw-predict` |

For the last three rows, set `inference.provider` to `gateway` and put the listed value in `inference.gateway.format`. The ferry company's relay takes InvokeModel requests, so the developer writes `provider: gateway` and `format: bedrock-invoke` in the settings file, then restarts the servers.